**Q: If Anthropic hosts my agent, doesn't that mean I have to put my MongoDB connection string inside the sandbox so the agent can query it?**

That is not how the Claude Cookbook's MongoDB Atlas recipe for Claude Managed Agents is built. Responsibility is split in two. Managed Agents runs the agent loop and the sandbox on Anthropic's side, and your application owns the data path to MongoDB, which in this Python notebook is a host-side `pymongo` connection. The database credential stays on your side of that boundary: it never enters the agent context, a cloud sandbox's environment, or a file the agent can read. The agent still reasons over what MongoDB retrieves and writes its verdict back without ever holding the credential. The recipe shows three ways to connect, and the rule holds on all of them.